Last spring Devon pulled his recipe-planning plugin out of review for Anthropic's directory because the work wasn't finished. It's done now, but the entry no longer appears in his list in the developer portal. He is considering copying the plugin into a new GitHub repository so he can start over.

He doesn't need the copy. A withdrawn submission reopens when the same repository and path are submitted again. The path is the folder within the repository that holds the plugin.

Devon goes to claude.ai/directory/manage, selects **Submit new**, and chooses **Plugin bundle** when asked what he would like to submit. He gives the same GitHub repository and the same plugin path as before, and the portal reopens the withdrawn submission. **Relist plugin** is a different control, meant for a plugin that was live and then delisted.